"Context" is the heading of the part of the commit-push-pr command that gives the repository's current state. The command is a Claude Code command file in the anthropics/claude-code repository. Under that heading are three list items, and each holds a shell command written as an exclamation mark followed by the command in backticks:

```markdown
## Context

- Current git status: !`git status`
- Current git diff (staged and unstaged changes): !`git diff HEAD`
- Current branch: !`git branch --show-current`
```